Listing your organization's members from the command line is an Admin API task, done in Claude's `ant` CLI with `ant organization:users list`. Organization management of this kind needs the newest `ant` release. Its reach also differs from an ordinary sign-in, which is confined to a single workspace: an admin sign-in can change things organization-wide. Only someone holding the admin role can sign in with the scope behind that access, `org:admin`.